A researcher leaves Claude Code working on her Mac over lunch and sometimes returns to find it halted by a rate limit error. She wants a desktop alert for that specific error.

The `StopFailure` hook event in Claude Code can be filtered this way. A hook is a shell command run automatically on an event, and this event's `matcher` field filters on error type. The `osascript` command is for macOS:

```json
{
  "hooks": {
    "StopFailure": [
      {
        "matcher": "rate_limit",
        "hooks": [
          {
            "type": "command",
            "command": "osascript -e 'display notification \"Rate limit reached\" with title \"Claude Code\"'"
          }
        ]
      }
    ]
  }
}
```

Other error types are `authentication_failed`, `oauth_org_not_allowed`, `account_on_hold`, `billing_error`, `invalid_request`, `model_not_found`, `server_error`, `max_output_tokens`, `cloud_credential_error` and `unknown`. The separate `Interrupt` event matches on interrupt source instead: `user`, `session` or `system`.